BYOP stands for Bring Your Own PIN, and the zoom-cobrowse-sdk skill has an example for it at `examples/byop-custom-pin.md`. The skill, part of the partner-built Zoom plugin in anthropics/knowledge-work-plugins, cites that example for two Zoom Cobrowse SDK tasks. One is using custom PIN codes, where it also points to `enable_byop` in its JWT authentication guide. The other is integrating through npm instead of the CDN.